Runs of a Claude Managed Agents agent that carry no customer-named principal are described as `{"type": "service_account"}`. The field reporting this is never absent, since every agent has an execution principal for its runs. In the Anthropic Terraform provider (`anthropics/anthropic`, public beta), the `anthropic_beta_agents` data source exposes it on each returned agent as `execution_identity`.

```hcl
data "anthropic_beta_agents" "agents" {}

output "first_identity" {
  value = data.anthropic_beta_agents.agents.items[0].execution_identity
}
```